**Q: Does `ccr:account_id` need converting before I compare it with what the spawn-runner hook gets, or with what we pass to `--lock-to-account`?**

No conversion is needed. In a session token from a Claude Code self-hosted environment (public beta, Team and Enterprise plans), `ccr:account_id` is the creating user's Anthropic account ID, a tagged `user_...` ID. The spawn-runner hook's `CLAUDE_RUNNER_ACCOUNT_ID` carries the same value and `--lock-to-account` accepts it, so all three compare as equal strings.

The form that differs is `act.sub`: `ccr:account_id` equals `act.sub` without its `user:` prefix, so strip that prefix if you start from `act.sub`. Sessions created by your organization's service identity omit `ccr:account_id` and carry an `agent:` subject in `act.sub`.